Seeing the result of a command immediately in the design workspace is what the Autodesk Fusion listing in the Claude marketplace calls "Real-time interaction with Fusion". The commands go to a Fusion session that is active at that moment. The software that makes this possible is the Fusion MCP server, which connects Claude to a live session of Autodesk Fusion.